**Q: Given how many agents ABC Legal runs, does their CTO think you should build an agent for any task you can?**

He doesn't. One of the working principles that Brandon Fuller, CTO of ABC Legal, drew from deploying Claude Managed Agents is that not every task deserves an agent. The cost of running agents is real, so every team has to think in terms of value over cost. In Fuller's view, the work consists of picking tractable problems that genuinely save time or create automation, and being willing to say that a given task is not worth an agent.